**Q: Do the worst safety outcomes, like serious events and deaths, get their own treatment in protocols from the clinical-trial-protocol skill, or are they folded into one big table?**

They are reported separately. The safety analyses in Anthropic's clinical-trial-protocol skill, part of the anthropics/healthcare repository, call for a detailed table of serious adverse events (SAEs). It shows frequency by System Organ Class and Preferred Term, relationship to the study intervention, and outcome: resolved, ongoing, fatal, or resolved with sequelae.

Adverse events leading to discontinuation get another separate table, also by System Organ Class and Preferred Term, with a treatment group comparison. Deaths receive individual participant listings with narratives covering cause of death, relationship to the intervention and timing relative to the last dose.